A tax manager gets questions about intercompany pricing and research credits, and she wants answers she can trace to the original authority. Alice Fong's May 2026 article says Anthropic's tax and treasury team uses Claude Cowork for this: transfer pricing, R&D credit and nexus questions are answered with primary-source citations. The team also runs indirect-tax and cash reconciliations on the same skill pattern that Anthropic's accounting team uses, where GL-to-subledger and bank reconciliations have their breaks classified and reviewer commentary drafted as a first pass. Fong lists this among her examples of how Anthropic's CFO organization uses Claude Cowork.